**`/workspace` files and the switch to `closed` egress mode**

`/workspace` holds a session's files in the sandbox pods of self-hosted Claude Managed Agents on Kubernetes. Moving an existing install to `egress.mode: closed`, the mode that blocks internet access from sandboxes, deletes the `/workspace` files of every session permanently. A session that has already finished loses its files too. Before making the change, wait for running sessions to finish and copy out whichever files you need.